**We signed a BAA with Anthropic a while back. I assume that locks us out of Enterprise Frontier Safeguards on Claude Platform on AWS?**

A Business Associate Agreement (BAA) alone does not lock you out. On Claude Platform on AWS, an organization can hold a BAA with Anthropic and still use Enterprise Frontier Safeguards (EFS), which is in beta. The blocker is HIPAA readiness: when that setting is turned on for an organization, the organization can't get EFS. Check whether HIPAA readiness is enabled on the specific organization you want to use. Keep in mind that EFS isn't a HIPAA-eligible service and your BAA doesn't cover it, so protected health information must stay out of any workspace that uses EFS.